**`--json` on Claude Code plugin and auth commands**

The `--json` flag was added to five plugin subcommands in Claude Code 2.1.268: `claude plugin install`, `uninstall`, `update`, `enable` and `disable`. The release also extended two existing JSON outputs. Each row of the plugin list gained `errorDetails`/`noteDetails`, and the auth status output gained `configDirectory`. The two commands with extended output are:

```bash
claude plugin list --json
claude auth status --json
```